**Q: My understanding is that once a profile is active, `ant` prefers it over anything in the environment. Correct?**

It's the reverse. The active or default profile on disk is the last thing the Anthropic CLI (`ant`) falls back to. Credentials resolve on a first-match basis, and everything else is checked earlier: an API key, an auth token, a profile named with `--profile` or `ANTHROPIC_PROFILE`, Workload Identity Federation env vars, and then the platform settings for Google Cloud, AWS, Microsoft Foundry (`ant` 2.6.0 or later) and Amazon Bedrock (`ant` 2.15.0 or later). The on-disk profile is used only when none of those match. A leftover `ANTHROPIC_API_KEY` is enough to take precedence over it. Run `ant auth status` to see which credential source and profile won.